An event handler in a restaurant-menu translation service throws when it tries to look up a job by an ID that turns out to be null. The developer suspects a malformed message. The logged event is a `workflow_run.error` with these values:

```
workflow_run_id: null
error.type: "max_workflow_runs_error"
```

The event is well formed. In Claude Managed Agents (beta), an agent with dynamic workflows starts runs for work with many pieces, and a session may have 10 runs open at once by default, idle runs included. This event reports that the agent tried to start another while the session was at that limit. The start was refused, no run was created, and the agent's tool call got an error.

The handler should skip the lookup for this event, since there is no run to find. The limit is server-set and not configurable, so an open run must end first.